`schema_enforcement_failed` is a value of the `stop_reason` field in Claude Messages API responses. It reports that a response produced with structured outputs or strict tool use did not match the schema supplied in the request. Such mismatches are rare. Models later than Claude 5.5 can return this stop reason, which lets an application learn of the mismatch from the `stop_reason` field in the response body.